A hospital librarian is asked to look over the citations at the end of a draft drug trial protocol and wants to know whether any group is missing or thin. The draft was made with the clinical trial protocol skill from Anthropic's life-sciences GitHub repository, which defines six categories for Section 11 (References), each with a target count.

Category A is FDA guidance documents (5-10) and B is similar clinical trials (10-20). C is device-specific references (5-10), included only if the intervention is a device. D is background literature (10-20), E is intervention documentation (2-5), and F is regulatory references (5-10).

Since this study tests a drug, the librarian should not expect category C. She can count the entries in the other five groups against those ranges and against the skill's overall target of 30-60 references.